**Type hints for a `tools` list that mixes custom tools and `wait`**

*Python, Anthropic SDK, async tools. I like annotated code. What element type covers both my own tools and the wait tool, and what about results?*

Use `ToolUnionParam` for the list. Anthropic's Python async tool loop example annotates `tools` with it, and that list holds the custom tools together with the wait tool. Results are typed as `ToolResultBlockParam`. The example also imports `MessageParam` and `ContentBlock`, and all four come from `anthropic.types`:

```python
from anthropic.types import (
    ContentBlock,
    MessageParam,
    ToolResultBlockParam,
    ToolUnionParam,
)

tools: list[ToolUnionParam] = [
    {
        "name": "list_packages",
        "description": "List the packages in the repository.",
        "input_schema": {"type": "object", "properties": {}},
    },
    {"type": "wait_20261101", "name": "wait", "max_wait_seconds": 600},
]
results: list[ToolResultBlockParam] = []
```

The example calls for the latest version of the SDK.